The `improvement_suggestions` array is the part of the JSON output in which the skill-creator plugin's Post-hoc Analyzer agent proposes changes to the skill that lost a blind comparison. Every entry has four fields: `priority`, `category`, `suggestion` and `expected_impact`. Sample entries in the template use priorities such as "high" and "medium" and categories such as "instructions", "tools" and "error_handling". One of them reads:

```json
{
  "priority": "high",
  "category": "tools",
  "suggestion": "Add validate_output.py script similar to winner skill's validation approach",
  "expected_impact": "Would catch formatting errors before final output"
}
```